**Claude Code 2.1.3: merged slash commands and skills, release channel toggle**

Claude Code 2.1.3, a release of Anthropic's terminal coding tool, merged slash commands and skills. The changelog describes the merge as "simplifying the mental model with no change in behavior." The same version added a release channel toggle to the `/config` command, with two choices available: `stable` and `latest`.